`?event={event_id}` is a suffix for a Claude Managed Agents session URL in the Console. Append it, replacing `{event_id}` with the ID of an event, and the URL deep-links to that specific event in the session viewer. Such a link is handy to include in error reports. The session viewer is available only to Developers and Admins.